**Expired or revoked credentials when reading flagged messages**

Once a credential has expired, been revoked, or is otherwise invalid, requests to read flagged messages through the Safety Cases API fail, and the fix is to replace it. Developers on Claude Platform replace their access token for flagged messages, and they also clear an old token left in the environment by running `unset ANTHROPIC_AUTH_TOKEN`. The status code that signals this situation is 401.